**Asked for state, but no block in the result**

Logs from a custom browser driver can show the state method running after a failed call, even though the error result contains no `browser_state` block. That is expected in the beta browser toolset of the Python and TypeScript SDKs. Only successful results end with the block, but state is requested after every call that returns a result, refused and failed ones included. The method being called is `_browser_state`, or `browserState` in TypeScript.